A video-game dialogue tool sends its first request the ordinary way and gets back a fallback credit token for a retry. A shared retry helper then adds `resumption` to every outgoing request, and the retry fails with a 400 error asking for a token the developer never received.

Two different tokens are being mixed. Resumable Messages, the Claude Platform beta enabled by the header `resumption-2026-10-08`, resumes a turn with a resumption token. A fallback credit token, by contrast, comes from a request made without Resumable Messages. The helper's retry carries the fallback credit token but no resumption token, and the API answers with an `invalid_request_error` whose `error.details.error_code` is `resumption_token_required`.

The retry should match the request that produced the fallback credit token, so the developer changes the helper to send it without `resumption` too.